**Q: I'm new to srt on Windows and keep seeing a `profile_stale_allow` warning, yet the sandbox starts fine. What does it mean, and should I care?**

It means that Anthropic Sandbox Runtime's Windows support (alpha) finished refreshing your profile grant, the read access sandboxed commands have to parts of your user profile, but could not remove some entries, for example because access was denied or a volume was unreachable. That outcome does not stop the session. You should care, though: a path named in the warning may stay readable to sandboxed commands until its entry is removed. `getWindowsProfileReadWarnings()` lists each such path as `profile_stale_allow`, at every start until the entry is gone, and `getWindowsProfileReadRefresh()` returns the result of the refresh run.